Before trusting a set of results, a research assistant wants to read the code that judges each output. He has the Retrieval Augmented Generation (RAG) cookbook from Anthropic's claude-cookbooks repository open and needs to know which files to look at.

The cookbook evaluates with the Promptfoo tool and keeps its test logic in two Python files. The test logic for the retrieval system is in `eval_retrieval.py`, and the test logic for the end-to-end system is in `eval_end_to_end.py`. The pair matches the two config files, `promptfooconfig_retrieval.yaml` and `promptfooconfig_end_to_end.yaml`.

Custom code is not the only option. Promptfoo also has a wide array of built-in tests, listed at https://www.promptfoo.dev/docs/configuration/expected-outputs/deterministic. The assistant can read the two Python files for the cookbook's own logic and consult that page for the ready-made tests.